**Can the Claude Go SDK fill in a struct for me from the model's answer?**

It can, through structured outputs, which make Claude's reply follow a JSON schema. Passing a struct as the schema is in beta in Go, so the call is `client.Beta.Messages.New`. Declare the struct with `json` tags, create a variable, and pass its pointer as `Schema`. The SDK generates and transforms the JSON schema from the struct, then unmarshals the response into your variable.

```go
type ContactInfo struct {
	Name  string `json:"name"`
	Email string `json:"email"`
}

func main() {
	client := anthropic.NewClient()

	var contact ContactInfo
	_, err := client.Beta.Messages.New(context.Background(), anthropic.BetaMessageNewParams{
		Model:     anthropic.ModelClaudeOpus5_6,
		MaxTokens: 1024,
		Messages: []anthropic.BetaMessageParam{
			anthropic.NewBetaUserMessage(anthropic.NewBetaTextBlock(
				"Extract the contact: John Smith (john@example.com)",
			)),
		},
		OutputConfig: anthropic.BetaOutputConfigParam{
			Format: anthropic.BetaJSONOutputFormatParam{Schema: &contact},
		},
	})
	if err != nil {
		panic(err)
	}
	fmt.Printf("%#v\n", contact)
}
```